**Why math-olympiad gives Haiku the full harness**

The math-olympiad skill, a Claude Code plugin for competition math with adversarial verification, does not trim its machinery for the Haiku tier. Its file `model_tier_defaults.md` directs "Give Haiku the full harness" and justifies this with one principle: "The skill's value is highest where the base model is weakest." On Haiku that harness includes 12 parallel solvers, 7 verifiers, a sweep of all 12 verifier patterns and a presentation pass with 3 drafts. The plugin is published in anthropics/claude-plugins-official.